**Settings > Usage in Claude**

Settings > Usage shows your current usage of Claude. While the new Claude experience that merges Claude Cowork and chat is rolling out, usage may be measured slightly differently for accounts that have the new experience and accounts that don't. The rollout happens in stages on Pro, Max, and Ultra plans, so accounts on the same plan get it at different times. On Team and Enterprise plans, it is available where Chat and Cowork unified is turned on.